**A backlog of shipping forms and the values inside them**

A logistics team with a large pile of PDF forms has two needs. One is throughput: getting a high volume of documents through Claude. The other is extraction: having Claude pull particular details, such as a shipment date, and supply them as inputs to a tool. PDF support on the Claude API combines with a feature for each, namely batch processing with the Message Batches API for the volume and tool use for the extracted inputs.